Claude Code appears in Anthropic's Compliance API only under some setups. Usage is left out when Claude Code authenticates with a Claude Console Developer API key, and it is also left out when Claude Code runs through any cloud platform. Either condition is enough for the exclusion. Claude Code cloud sessions, which run on cloud infrastructure, are a separate exclusion, unless the session belongs to a project in the new projects experience.